# Troubleshooting: a Claude Code mod's pane does not appear

A mod is a Claude Code plugin that can open a pane, an area it draws in, by calling `$.ui.open`. When nothing shows up, start with the call's result. It resolves to `{ isPlaced: true }` when the pane appears. For a pane that is waiting, `isPlaced` is `false` and `reason` is a string explaining why.

**The mod opened the pane by itself in a narrow terminal.** A pane opened from a timer or a `turn.start` hook needs a terminal at least 144 columns wide, so that a pane nobody asked for cannot take over a small screen. The threshold drops to 110 columns after the user has opened that pane once themselves. Panes opened by a user action, such as a command or a button press, appear at any width. The waiting pane shows once the user opens it or widens the terminal. A toast notification can announce it in the meantime:

```javascript
const result = await $.ui.open({ id: 'hello-tabs' })
if (!result.isPlaced) $.ui.toast('Run /hello-tabs to open the pane')
```

**The command was typed during a turn.** It waits for Claude's turn to end. Adding `immediate: true` when registering the command lets it open the pane while Claude is working.

**Nothing draws in VS Code.** Check the extension version. The chat panel shows what a mod draws with version 2.1.299 or later. A session that doesn't fetch feature flags, such as one on Amazon Bedrock, needs 2.1.304 or later. When the panel is drawing, the `ui.render` hook sees `e.surface` set to `vscode`.